Whether an estimated tax payment will clear on its due date is a question for `cash-flow-snapshot`, reached by asking for a "cash forecast". Keeping next quarter's estimate on reconciled numbers calls for `/close-month` ("close the month"), and tracking the tax set-aside over time calls for `report-builder` ("build me a report"). No more than three such offers are made, and one the owner turned down earlier in the session is not repeated. These follow-ups, with the cash forecast as the natural first, close the `tax-prep` skill in Anthropic's small-business plugin.